"Lay the groundwork" is the opening section of AI Fluency for Scientists (beta), a Claude Academy course for life scientists. It advises learners to develop a plan before giving an AI their work, covering how they will collaborate with it and what data they feel comfortable sharing. Learners finish the section with an understanding of different approaches for collaborating with AI and with rules for what they want to share.